**The CAD adapter in Claude for Manufacturing**

Claude for Manufacturing is a plugin in the GitHub repository anthropics/claude-plugins-official. Its skills reach computer-aided design (CAD) software through one reference file, `cad-adapter.md`, which defines a set of operations called the adapter surface. Fusion is the only CAD backend the plugin reaches today, yet the skills downstream of the file are written against the surface and not against Fusion's own commands. The stated aim is that a second CAD connector can arrive later as an implementation of the surface, with no rewrite of the skills.

Three callers depend on the adapter. The first is the `design-space-explore` skill, which handles variants of a model that already exists. It reads parameters, applies parameter sets, reads properties and creates variant documents, and it never designs from scratch. The second is step 7 of the `rfq-to-quote` skill, known as the design step. The third is the CAM (computer-aided manufacturing) path of the `quote-build` skill. That path takes the model that `rfq-to-quote` built and the estimator confirmed, and works out setups, operations, toolpaths and machining time on it.

The adapter allows for more backends, but no second one exists yet, and the plugin has no fallback when Fusion is absent. No connector currently reaches SolidWorks, Creo, NX or Inventor. A plant whose engineers work in any of those four systems runs the plugin's paths that need no CAD.